Three steps are what a user is asked to take when the judge, worker or deep-worker sub-agent is missing from a Claude Code session's agent list: open `/plugin` and confirm that math-proof is installed and enabled, restart Claude Code, then enter the same command line once more. The run does not start in the meantime; it halts ahead of its first round. A sub-agent counts as missing only when neither its bare name nor its plugin-scoped name appears. These instructions come from the siege skill of the math-proof plugin, `/math-proof:siege`.